**Confirmation and `-y` in `claude plugin prune`**

`-y` (long form `--yes`) skips the confirmation prompt of Claude Code's `claude plugin prune` command. With it, the orphaned auto-installed dependencies are removed and the command prints `Removed N auto-installed plugins: <names>`. Without it, an interactive terminal shows the list and asks `Remove? [y/N]`, and removal waits for your confirmation. Either answer at that prompt yields exit code `0`. All of this applies when `--dry-run` isn't passed.

```bash
claude plugin prune -y
```